Two friends help the Model Context Protocol (MCP) project in their spare time without shipping features. Amara answers newcomers' questions on Discord and organized an MCP event. Jun reproduces reported bugs and checks releases. Both think of this as side work that nobody tracks.

SEP-2148, the MCP Contributor Ladder created 2026-01-15 and now Final, recognizes both kinds of effort as pathways to advancement. Amara's work is community building, which includes onboarding new contributors, facilitating working groups, supporting the community on Discord and GitHub discussions, and organizing events or representing the project at them. Jun's work falls under quality and security, which includes bug triage and reproduction, security review and analysis, improving test coverage, and release validation. Each of them can point to this work when seeking a role. SEP-2148 is kept as a historical record of the accepted design.